**The three components of the claude-quickstarts `agents` project**

The `agents` project in anthropics/claude-quickstarts, a minimal implementation of LLM agents on the Claude API, is made of three components:

- `agent.py` manages Claude API interactions and tool execution.
- `tools/` holds the tool implementations, covering both native tools and MCP tools.
- `utils/` holds utilities for message history and for connections to MCP servers.

One of the three is a single Python file, and the other two are directories.